A 413 response with the error `request_too_large` stops an e-learning platform's weekly job. It packs the full transcripts of several thousand lectures into one submission to Claude's Message Batches API, the asynchronous bulk version of Messages requests, asking for a quiz per lecture. The developer is puzzled because the request count is far below the 100,000 allowed.

Size is a separate limit. A Message Batch can total no more than 256 MB, and a larger submission might be answered with that 413 error. Splitting the transcripts across several batches, each within 256 MB, resolves it.

When a batch misbehaves in other ways, two further checks are worth making. One is that every request in the batch names a model that the Message Batches API supports. The other is that the batch has not been canceled.